**Showing a thinking indicator on the right question**

Mei's data-analysis tool lets analysts queue several questions for Claude Code. She wants a progress indicator beside the question being thought about, but her code learns which one that is only when the first reply text appears.

In the TypeScript Agent SDK, `thinking_tokens` frames solve this. On Agent SDK v0.3.260 or later, every `thinking_tokens` frame of a turn carries `user_message_uuid`, the echoed `uuid` of the user message the turn is answering. The application can attribute thinking progress to a sent message without waiting for the turn's first reply.

Mei sets the optional `uuid` field on each question, since Claude Code echoes a `uuid` only if the message has one. When a `thinking_tokens` frame arrives, she finds the question whose `uuid` equals `user_message_uuid` and updates its indicator.